**When a Claude Code hook exits 1 and is still treated as a success**

An exit status of 1 doesn't always produce an error in Claude Code. If a `PreToolUse` hook, or one on a similar event, has written a well-formed JSON object matching the output schema, that object determines what happens and the status is disregarded. The same goes for every code apart from 0 and 2, so valid JSON output is what governs the result. The override doesn't extend to a hook set up so that its failure blocks the action, which is marked as failed.